**The silent path of a credential helper**

The silent path is how a credential helper, the executable that prints the inference token for Claude Desktop on 3P, gets a token without user input: a cached token or a refresh-token grant. A well-behaved helper tries it whenever the environment variable `CLAUDE_HELPER_CONTEXT` has any value other than `interactive`. If the attempt fails, the helper exits non-zero and does not block waiting for input. Claude Desktop regards that exit as a refresh failure and displays it to the user.